**Reviewing a pull request that adds photo uploads to our support bot. The author never turns on any "image mode" for Claude. Did they forget a setup step?**

They didn't. Claude's ability to read images is called vision, and its status is "Always on" for the Messages API. Claude Managed Agents has the same "Always on" status, and every Claude model supports vision, so the model already in your bot can take the photos.

What you should review is how each photo is sent: it goes in an `image` content block, as base64-encoded data, a URL, or a `file_id` from the Files API. Check the deployment target too, because Amazon Bedrock, Amazon Bedrock (bedrock-runtime), and Claude Models on Google Cloud (Google managed) accept base64 only.